How fast does the attempt run when another model takes over a refused Claude API request that used fast mode? Claude Platform has rules that determine the speed of that fallback attempt. What a developer should set is spelled out for each way of falling back. The speed rules and the settings together make up the reference topic named Fallback with fast mode.